An internal chargeback rate can sit above what the model provider charges, and a Claude apps gateway can meter at it once all replicas run Claude Code v2.1.271 or newer. One consequence appears when `gateway.yaml` has an `admin:` block: spend limits count the marked-up amount, and developers hit their caps earlier. If the gateway also sends its rates to signed-in clients, those developers need v2.1.271 or later to see the markup. The setting is a `multiplier` over 1 and at most 10, here for 120%:

```yaml
pricing:
  multiplier: 1.2
```